The event `workflow_run.phase_ended` comes with an ordering promise in Claude Managed Agents (beta). Every phase of a dynamic workflow run that starts also ends, and a phase still open when the run ends gets its `workflow_run.phase_ended` before the run's `workflow_run.status_ended`. Archiving changes only where the events are found. After the session is archived, neither one arrives on the stream, and a client reads them by listing the session's events.